**What are the two extremes for Claude Opus 5.5 on coding work, best quality and cheapest?**

Among the reported configurations in Anthropic's 134-task coding benchmark (Claude Managed Agents, October 21 to 23, 2026), both extremes were Claude Opus 5.5 working alone, at different effort levels. At `medium` it had the highest pass rate and the highest cost: 72.1% passed, $4.78 USD per attempt, $6.63 USD per passed attempt. At `low` it had the lowest of both: 63.0% passed, $1.84 USD per attempt, $2.92 USD per passed attempt. That makes `low` 62% cheaper (95% interval 59% to 64%) and 9.1 percentage points lower (5.0 to 13.3), a comparison added after the runs. Costs are token costs at list prices and exclude session runtime.